# Picking the Right Model: Auditing and Sweeping an Eval

"Picking the Right Model" is a workshop from Anthropic's Code with Claude conference. Its materials sit in the `rightmodel/` folder of the GitHub repository anthropics/cwc-workshops, under the Apache-2.0 license. They are workshop materials only: they are not maintained, and contributions are not accepted.

The session shows how Claude Code can use a SKILL for two jobs on an LLM evaluation suite, or eval. The first job is to audit an existing suite for reliability issues. The second is to sweep the same eval across models and two inference parameters, extended thinking and effort. The purpose is to find the configuration that gives the best quality-per-dollar and quality-per-second for a particular task.

Each job is one phase of the workshop. Phase 1, the audit, is a take-home that attendees point at their own eval suites after the conference. Phase 2, the sweep, is the exercise built live in the session. The workshop README gives its reason for including the audit in one line: "A sweep is only as trustworthy as the eval underneath it."

The sweep method is written down in `references/sweep.md`, part of the `eval-audit-and-sweep` skill. It explains how to wrap any eval in a model x thinking x effort grid, where each cell is one combination of those three settings. Pass rate, cost and latency are instrumented per cell. The output is three comparison plots and a recommendation of one sentence.

Taking part requires Claude Code and an `ANTHROPIC_API_KEY`. Attendees who use the stand-in benchmark tau2-bench instead of their own eval (Option B) also need `git` and Python 3.12 or 3.13.